Splitting Claude API traffic between Claude Opus 5.6 and Opus 5.5 adds no capacity, since both draw on the same per-minute request, input token, and output token limits. So do Sonnet 5.6 with Sonnet 5.5, Fable 5.1 with Fable 5, and Opus 4.8, 4.7, 4.6, and 4.5 (grouped as Opus 4.x, with 4.5 deprecated on the Claude API). Limit increases and workspace rate limits are shared too. Fable 5.2, Opus 5, Sonnet 5, Sonnet 4.6, Haiku 5.5, and Haiku 4.5 share with no other model. Each grouping is a rate limit row.